**Reusing a conversation that keeps getting longer**

Planning a wedding with an AI assistant can take dozens of messages, and the app resends the full history on every turn. To keep requests small, its developer has been deleting older messages, which makes the assistant lose track of the guest list.

Prompt caching in the Claude API lets the history stay and be reused. For a multi-turn conversation, the breakpoint (a `cache_control` marker that ends the cached prefix) goes on the last content block of the most recently appended turn:

```json
// Last content block of the last user turn
messages[-1].content[-1].cache_control = {"type": "ephemeral"}
```

Each subsequent request then reuses the entire prior conversation prefix. Caching is a prefix match on exact bytes, so this depends on appending new turns while leaving earlier ones untouched. Deleting or rewriting an old message changes the prefix and invalidates everything after that point.